**`count_tokens` and the `compaction` parameter**

`POST /v1/messages/count_tokens` in the Claude API accepts the beta `compaction` parameter and ignores it. On `POST /v1/messages` that parameter causes the conversation to be summarized, but the counting endpoint performs no such step. The count it returns is for the conversation in `messages` as sent, even when the body includes this:

```json
{
  "compaction": {"type": "summarize"}
}
```